Sometimes a Model Context Protocol (MCP) server needs more from the client before it can complete a request. Under protocol version 2026-07-28, the server signals this with an `InputRequiredResult`. The things it needs the client to do are expressed as `InputRequests`, which are requests initiated by the server, and the client's results for them are expressed as `InputResponses`. Together these three types make up the schema's Multi Round-Trip group.